**Security rules for Zoom Cobrowse SDK authorization**

The Cobrowse SDK authorization reference in the partner-built Zoom plugin, part of Anthropic's knowledge-work-plugins GitHub repository, lists three security rules for the JWTs that authenticate customers and agents in Zoom Cobrowse sessions. Tokens are to be generated server-side only. The SDK Secret, which signs those tokens, is never to be exposed in client code. Expiration times should be reasonable.